**Proving the exchange works from a pod shell**

An `access_token` beginning with `sk-ant-oat01-`, accompanied by `expires_in` in seconds, shows that an EKS pod's Workload Identity Federation setup for the Claude API is sound. You can request one with curl alone. First load the projected token:

```bash
JWT=$(cat "$ANTHROPIC_IDENTITY_TOKEN_FILE")
```

Next build a JSON body with `$JWT` as `assertion`, `grant_type` set to `urn:ietf:params:oauth:grant-type:jwt-bearer`, and the `federation_rule_id`, `organization_id`, `service_account_id` and `workspace_id`. Send it with the header `content-type: application/json` to `https://api.anthropic.com/v1/oauth/token`.